Picture a script that creates a destination for OpenTelemetry API tracing on Claude Platform, tests it, updates it later and finally deletes it. Each step has a matching request, and a list request is available too; the requests cover the destinations and their workspaces. Together they form the telemetry destinations API, whose reference sits under a beta path: `https://platform.claude.com/docs/en/api/beta/organization/telemetry_destinations.md`.